Pliant's connector for Claude covers spending and receipts as two of its key features. Under Spending, a Claude user can explore transactions, account activity and trends held in Pliant, the corporate card and spend management platform. Under Receipts, the user can find receipts and get their Pliant receipt-inbox address.